**Q: Early Anthropic TypeScript SDK trivia: when did errors get status codes in their messages, and since when could you install straight from GitHub?**

Status codes came first. Version 0.6.5 of the Anthropic TypeScript SDK (`anthropic-sdk-typescript`), released on 2023-10-11, added the status code to error messages. It also exported a root error type from the package and supported importing node or web shims manually.

Installing from GitHub followed about six weeks later: version 0.10.0, released on 2023-11-21, allowed installing the package directly from GitHub. Both releases predate the messages endpoint, which arrived in 0.11.0 on 2023-12-19.